Comparing, inspecting and converting Claude API objects is built into the Anthropic Ruby SDK. Two responses holding identical values are equal under `==`, since equality is based on structure. For conversion there are helpers including `#to_json`, `#to_yaml`, `#to_h` and `#deep_to_h`, and pretty-printing covers classes as well as their instances. Parameter and response objects inherit all of this from `Anthropic::Internal::Type::BaseModel`.

```ruby
param = Anthropic::MessageParam.new(role: "user", content: "Hello, Claude")
param.to_h
param.deep_to_h
param.to_yaml
```